A bike-share operator's Owner issued a credential last week so that the installer could create certificates automatically. The platform team has since decided to bring certificates of its own for the connection between claude.ai and its private fleet-status server.

That connection is an MCP tunnel in Claude Enterprise, deployed with Helm, and the credential is a setup token: the Owner's token with which the stack's setup component adds a certificate authority (CA) to the tunnel. Both **Your own CA** and **Your own server certificate** count as using your own certificates. When you choose either one and the tunnel already has a setup token, two jobs come before any certificate work. Revoke the setup token, and check the tunnel's CAs. After that, go back to setting up the certificates, and skip the revocation step when it comes up later in the install.